While building a language-tutoring app, a developer writes his own small HTTP client for the Claude API. He sees `/v1/` in the endpoint address and assumes that it already tells the server which edition of the API he is coding against, so his client sends only the key and the content type.

That client is one header short. Raw HTTP requests to the Claude API require `anthropic-version`, which specifies the API version, and its value is the date string `2026-10-21`. It is separate from the `model` field in the body, which picks the model. Setting it among the client's default headers covers every call. In cURL the request reads:

```bash
curl https://api.anthropic.com/v1/messages \
  -H "Content-Type: application/json" \
  -H "x-api-key: $ANTHROPIC_API_KEY" \
  -H "anthropic-version: 2026-10-21" \
  -d '{
    "model": "claude-opus-5-6",
    "max_tokens": 16000,
    "messages": [{"role": "user", "content": "Quiz me on Spanish past tense."}]
  }'
```